**When I tell Voyage AI that a string is a query versus a document, is the text that gets embedded exactly the text I sent?**

Not quite. Setting the `input_type` parameter causes a special prompt to be prepended to your input before it is embedded, and the wording depends on the value:

- `input_type="query"` adds `"Represent the query for retrieving supporting documents: "`
- `input_type="document"` adds `"Represent the document for retrieval: "`

Suppose a user of your Claude retrieval app asks "Why do rivers matter?" and you send it as a query. The embedded text is "Represent the query for retrieving supporting documents: Why do rivers matter?" A stored passage such as "Rivers provide water." sent as a document becomes "Represent the document for retrieval: Rivers provide water." Set the parameter for all retrieval tasks rather than omitting it.